Suppose an IT admin or the user actually affected by a Claude problem needs to take part in an open Anthropic support case. They are not part of it by default, because a conversation begun in the support messenger has only its originator as a participant. The originator brings them in by answering from the email thread with those colleagues on cc, after which whatever they send back lands in that one conversation.